**`Not loaded: rename <path>` and `N skill or command names refused`**

Two Claude Code configuration warnings concern refused names:

```text
Not loaded: rename <path>, then restart — its name uses "<name>", a name reserved for the skills synced from your claude.ai account
N skill or command names refused: run with --debug to see which ([names]), rename, then restart
```

The first means Claude Code did not load the item at `<path>` because its name uses a reserved name; rename it and restart. For the second, run with `--debug` to see which names were refused, rename them, and then restart.